**Q: RICE formula in the roadmap-update skill? And what units for Reach and Effort?**

The roadmap-update skill of Anthropic's Product Management plugin scores each initiative on four dimensions and combines them this way:

```
RICE = (Reach x Impact x Confidence) / Effort
```

Reach is the number of users or customers that the initiative will affect in a given time period. The skill asks for a concrete number, such as "500 users per quarter". Effort is measured in person-months of work, and the count includes engineering, design and any other functions involved. Effort is the only divisor, so when two initiatives have equal Reach, Impact and Confidence, the one that needs fewer person-months gets the higher score.